**`auth_system.py` in Anthropic's agentic coding scaling guide**

`auth_system.py` is the sample file shown as Claude Code's response in the test-driven development example of Anthropic's guide "Scaling agentic coding across your organization". Its main class, `AuthSystem`, has the methods `register`, `login`, `generate_access_token`, `generate_refresh_token`, `verify_token`, `request_password_reset` and `reset_password`. A `User` class and two exceptions are defined in the same file:

```python
class AuthenticationError(Exception):
    """Raised when authentication fails"""
    pass

class ValidationError(Exception):
    """Raised when input validation fails"""
    pass

class User:
    def __init__(self, id: int, email: str, password_hash: str):
        self.id = id
        self.email = email
        self.password_hash = password_hash
```